**Why an ongoing Slack thread changed models**

An ongoing thread with Claude may move to another model right after someone posts in it, though nobody there requested a change. That happens when the channel has a new default model in Claude Tag, since active threads adopt it upon the next posted message from any participant. Threads where a person earlier had Claude switch models are left as they are. Claude Tag is offered on Team and Enterprise plans.